`sshTransport` is the Claude Desktop setting that chooses the client for SSH remote sessions, and its value `builtin` selects the app's built-in SSH client. It serves as a stopgap on Windows while firewalls or endpoint security software still block `ssh.exe`, the OpenSSH client, from outbound access. Set `builtin` for Windows devices only. The stopgap is partial: the session's terminal runs `ssh.exe` whichever client makes the connection, so the terminal remains blocked.